# Worked example: Google Drive through a gateway in Claude Desktop on 3P

An administrator lists Google's Drive server in `managedMcpServers`, the key for connectors deployed to users' devices. The entry points at the company's own gateway, and `mcpFileUploadsEnabled` and `mcpFileMentionsEnabled` are both `true`. Devices run Claude Desktop 20.12914.0.

**The gateway.** Claude can send files to Google's Drive and Gmail servers behind a gateway on one condition: the gateway passes on the names and descriptions of Google's tools. This gateway does.

**Picking a file.** Dana types @ and part of a file name in a task. The characters after @ go to Google Drive at once, before she sends her message, and she picks a file from her own Drive. The feature needs 20.12914.0 or later and is off by default. It also works in chats, and with Box when Box's own server has an entry. In the Enterprise Admin Console the setting is **Let members add files with @**, which does nothing in a HIPAA-ready organization.

**Uploading a photo.** Dana asks Claude to upload a HEIC photo. From 20.10192.0, Claude Desktop removes location and camera details from JPEG, PNG, WebP, HEIC, and AVIF photos before sending them, leaving only details that it can't read. Because Dana signed in to the gateway, the removal applies. Had she signed in to Google's own Drive server, the photo would have kept those details, and people able to open it in Drive could see where it was taken.

**Uploading by hand.** Dana can also click the **Google Drive** button on a file's card. That option is unavailable if the server's `toolPolicy` blocks `create_file`.